Startup code for a parcel-tracking chatbot reads the identity provider's JWT from disk and juggles four Anthropic IDs. Its maintainer wants all of that in one file. A Workload Identity Federation profile, read by the Claude SDK and the `ant` CLI, fits. Saved as `configs/production.json` in the Anthropic configuration directory, it looks like this:

```json
{
  "version": "1.0",
  "authentication": {
    "type": "oidc_federation",
    "federation_rule_id": "fdrl_...",
    "service_account_id": "svac_...",
    "identity_token": {
      "source": "file",
      "path": "/var/run/secrets/anthropic.com/token"
    }
  },
  "organization_id": "00000000-0000-0000-0000-000000000000",
  "workspace_id": "wrkspc_...",
  "base_url": "https://api.anthropic.com"
}
```

The rule, service account, and token location sit inside `authentication`, while the organization, workspace, and base URL are top-level. Setting `ANTHROPIC_PROFILE=production` loads the file. If the JWT's location differs between deployments, he can omit `authentication.identity_token`. The SDK then falls back to `ANTHROPIC_IDENTITY_TOKEN_FILE` (a path) or `ANTHROPIC_IDENTITY_TOKEN` (the literal JWT) from the environment.